More than 20 times its monthly average: that is how Anthropic sizes the 271 extra fixes in Mozilla's April release, which came after fixes Mozilla shipped in March 2026. People kept the patching decisions in Mozilla's process, while the model widened the scope of what was reviewed. "Defenders finally have a chance to win, decisively," said Firefox CTO Bobby Holley. The model Mozilla used for the April fixes was Claude Mythos Preview.